**Making a setting outlast the current Agent SDK session**

An application built on the TypeScript Agent SDK sometimes needs a choice to survive into future sessions. Two settings can be persisted to disk from a running query: the output style (`outputStyle`, through the `"localSettings"` source) and the effort level (`effortLevel`, through the `"userSettings"` source, from SDK v0.3.277). Both take string values, and neither source accepts a second key. Later sessions see the saved value when they load that source. The call that does this is `updateSettings()`, found on the `Query` object in `@anthropic-ai/claude-agent-sdk`.